Every ski season, a resort group's reservations manager needs new groups of agents to take incoming calls at each property, and those groups come down in spring. Each property is a Zoom sub account, and her developer wants to script the work.

The classic OAuth scope `phone:master`, a permission to view and manage all sub accounts' Zoom Phone information, covers it. In the scopes reference of the Zoom plugin for Claude (anthropics/knowledge-work-plugins), its associated APIs include "Create a call queue", "List call queues", "Add members to a call queue", "Assign numbers to a call queue", "Get call queue recordings" and "Delete a call queue".

Shared line groups fall under the same scope, through "Update a shared line group", "Update a shared line group policy", "Update an SLG policy setting" and "Delete a shared line group". So do "List auto receptionists", "Get an auto receptionist" and "Update an auto receptionist policy".